**How can I tie a Claude Academy enrollment back to a person in our member list?**

Look at the enrollment's `actor` object. When `actor.type` is `user_actor`, the enrollment belongs to a member, and `actor.user_id` is the same user ID that the Admin API's List members call returns, so you can match on it. That actor also has `actor.email_address`, the member's verified email address, which is `null` if they have none.

Check the type first. Anthropic can add other actor types, and only a `user_actor` has those two fields. In Python, with the enrollment parsed into a dict:

```python
actor = enrollment["actor"]
if actor["type"] == "user_actor":
    user_id = actor["user_id"]
    email = actor["email_address"]  # may be None
```